`limit` is an optional query parameter of `GET /v1/organizations/webhooks`, the beta Claude API call that lists an organization's webhook endpoints. It sets how many items each page holds and accepts numbers from `0` to `100`. Its default is `0`, which stands for 20 items rather than for none. The request below asks for pages of 50 and includes the required beta header.

```bash
curl "https://api.anthropic.com/v1/organizations/webhooks?limit=50" \
    -H 'anthropic-beta: webhooks-2026-10-07' \
    -H "Authorization: Bearer $ANTHROPIC_API_KEY"
```